Although the tool search tool runs server-side on the Claude API, it is not metered as a separate server tool. For that reason, the `usage.server_tool_use` object in a response contains no tool search field. What gets counted is the material that a search brings in: each tool definition loaded into context adds to input tokens, in the same way that any other tool definition does.